**Cutting a release of the QuickDesign CLI**

Shipping a new QuickDesign CLI version to npm takes two commands: `npm version patch` (or `minor` or `major`) to bump, tag and commit, then `git push --follow-tags`, after which CI builds and publishes. A rehearsal is available through `gh workflow run publish.yml -f dry_run=true`. A mis-tagged release is blocked, because a git tag that disagrees with `package.json#version` makes the run fail loudly. The automation behind this is the GitHub Actions workflow `.github/workflows/publish.yml`, which runs `npm publish` when a tag is pushed to `main`.